**Avoiding or mirroring the model catalog download**

By default, Claude Desktop gets its model picker labels from Anthropic's Claude Code model catalog on `downloads.claude.ai`. Version 2.110.0, dated 2026-09-15, offered third-party (3P) administrators two alternatives. To serve the catalog and its signature file from an internal mirror, with the app continuing to check the document against its built-in key, point `modelCatalogUrl` at the mirror. To send no catalog request at all and stay with the labels built into the app, give `modelCatalogEnabled` the value `false`.